**Why an older Claude model does not stay available**

Someone who has relied on a particular Claude model may wonder why Anthropic cannot simply keep offering it alongside newer ones. Maintenance overhead and capacity constraints do not currently allow past models to remain publicly available, even though Anthropic would prefer to keep them. The process by which older models leave public access is model deprecation and retirement, which Anthropic regards as a routine stage in a model's lifecycle.